A re-emitted `session.thread_status_idle` event with `stop_reason: end_turn` can arrive for a Claude Managed Agents (beta) subagent thread without the model being sampled. Beforehand, each of the thread's pending tool calls is closed with an error tool result: "Tool execution was interrupted before completion. Please retry." This sequence is the outcome of sending `user.interrupt` to a subagent's thread while it is blocked on `requires_action`.